DLQ replay, the reprocessing of messages held in a dead-letter queue, is half of the fallback for a webhook processor outage in the High-Volume Meeting Platform pattern of the partner-built Zoom plugin for Claude. The other half governs acceptance: a webhook is accepted only after it has been written to the queue. The plugin states the fallback as "accept only after queue write, use DLQ replay."